Noor saved her branch-review routine as a slash command last month. Now she wants it to check one more thing, and she wants to try the new version without closing her session.

Her command is a saved Claude Code dynamic workflow, a JavaScript script that orchestrates subagents. She can edit its `.js` file directly or ask Claude to make the change. Either way, the order is:

1. Run `/workflow-authoring`. This bundled skill loads the script-writing reference that Claude works from, and it needs Claude Code v2.1.248 or later.
2. Edit the file, or tell Claude what to alter.
3. Run `/reload-skills`, which re-reads the workflow directories so the current session picks up the edit.
4. Run `/<name>` again, using the workflow's own name.

Project workflows are kept in `.claude/workflows/` and personal ones in `~/.claude/workflows/`, so Noor looks for the file in whichever location she chose when saving.